Kenji, the only programmer at a travel startup, wants his own product to query the web and pull content from pages, and his codebase is split between Python and TypeScript. Chatting with a search tool is not enough, because the calls have to live in his code. The `parallel-api` skill in the Parallel plugin for Claude is aimed at that case: it is for building apps and agents on the Parallel API. The skill's description lists six parts of that API: Search, Extract, Responses, Task, Decisions and Monitor. It names two ways to reach them, the parallel-web Python and TypeScript SDKs or REST. An SDK is a software development kit, a library for a given language. Both of Kenji's languages are covered by the parallel-web SDKs, and REST is the alternative.